An engineering manager named Owen is sending his team through Anthropic's Agent SDK workshop, which uses the SDK's Python API. Before handing out API keys he wants a rough idea of the bill, and a way for people to watch their spending as they go.

The workshop's figures are approximate. At default settings, its four-stage guided demo runs under $0.10 with Sonnet (the default model is `claude-sonnet-4-6`) and perhaps $0.30–0.50 with Opus (the workshop lists `claude-opus-4-6`). The cost of iterating in the breakout exercises depends on how much each person runs, and the suggested budget is a dollar or two for an active session.

For tracking, the SDK prints the cost after each turn in a line like this:

```
[done — 3 turn(s), $0.0234]
```

Owen's team can read that line as they work.